**Why are there two npm packages for Claude on Google Cloud? Is one just a renamed copy of the other?**

They are separate TypeScript clients for separate offerings, so choose by who manages the models you use:

- **Claude Models on Google Cloud (Google managed):** the `AnthropicVertex` client, from `@anthropic-ai/vertex-sdk`.
- **Claude Models on Google Cloud (Anthropic managed):** the `AnthropicGoogleCloud` client, from `@anthropic-ai/google-cloud-sdk`. This client is in beta.

```bash
# Google managed
npm install @anthropic-ai/vertex-sdk

# Anthropic managed (beta client)
npm install @anthropic-ai/google-cloud-sdk
```

The beta `AnthropicGoogleCloud` client also takes a workspace ID, which you pass as `workspaceId` to its constructor or set in the `ANTHROPIC_GOOGLE_CLOUD_WORKSPACE_ID` environment variable.